**What a spend limit request needs in order to authenticate**

Reading members' limits with a GET call takes the `read:spend_limits` scope, while changing something with a POST or DELETE call takes `write:spend_limits`. A tool that does both needs both scopes. These scopes sit on an Admin API key, which is sent in the `x-api-key` header of each request to `https://api.anthropic.com`. Such keys should stay out of source control and away from any public place. This is the authentication scheme of the Claude Enterprise Admin API, available in public beta to organizations on Enterprise plans that have usage credits enabled.